Who decides how much a Claude model thinks? On earlier models the developer can do it manually through `budget_tokens`, a mode known as extended thinking. On a model such as Claude Sonnet 5.5 the model makes that decision itself, which is called adaptive thinking. The developer still steers it, trading off thinking depth, latency, and cost for each workload by picking a level for the effort parameter.